A platform engineer at a logistics firm is building a Claude Code plugin and wants to see how someone would write a helper that pushes releases through several environments. She has no model to start from. Anthropic's claude-plugins-official repository has one. Inside the plugin-dev plugin, the plugin-structure skill includes an advanced example, a sample plugin named `enterprise-devops`. That sample contains an example agent file at this path:

```
agents/orchestration/deployment-orchestrator.md
```

The file describes a specialized agent for orchestrating complex deployments across multiple environments. It sits beside `rollback-manager.md` in `agents/orchestration/`, and the sample's `plugin.json` manifest lists `"./agents/orchestration"` in its `agents` array. She can read the file as a worked illustration of where such an agent lives and what it contains.